`anthropic-version` is a default header in the Anthropic TypeScript SDK. The SDK fills it in with the API version that belongs to the major SDK version you installed. A single request can replace it through `headers` in the second argument, as shown here. Be careful with this override: it might lead to incorrect types and to other unexpected or undefined behavior in the SDK.

```typescript
const client = new Anthropic();

await client.messages.create(
  {
    max_tokens: 1024,
    messages: [{ role: "user", content: "Hello, Claude" }],
    model: "claude-opus-5-6"
  },
  { headers: { "anthropic-version": "My-Custom-Value" } }
);
```